# The metrics block in the Claude Code ROI report prompt

A report built with the prompt in report-generation-prompt.md, from the anthropics/claude-code-monitoring-guide repository, rests on two inputs. One is Linear: the command runs `claude -p` and instructs Claude to analyze the team's velocity for the last sprint through the Linear MCP, Claude Code's integration with Linear. The other is a JSON object of Claude Code metrics, placed directly in the prompt for Claude to combine with that analysis. The object sits inside a double-quoted shell string, and its own quotes appear as `\"`.

Six fields sit at the top of the object: `claude_code_sessions`, `total_cost`, `pull_requests`, `avg_session_duration`, `top_users` and `cost_per_pr`. Three nested objects follow. The first, `token_usage`, gives input and output tokens along with their costs. The second, `tool_usage`, counts uses of five tools, while `tool_acceptance_rates` covers only three of them:

```
  \"tool_usage\": {
    \"Edit\": 356,
    \"MultiEdit\": 128,
    \"Write\": 73,
    \"Read\": 892,
    \"Bash\": 204
  },
  \"tool_acceptance_rates\": {
    \"Edit\": 0.81,
    \"MultiEdit\": 0.92,
    \"Write\": 0.65
  }
```

These figures, like all the values in the object, are sample data. The first of the guide's customization tips is to adjust the JSON so that it matches a team's actual telemetry data, and another is to include further metrics such as error rates or deployment frequency. The remaining tips concern the wording of the request: add team-specific context, name a specific time period (the guide's example is "for June 1-7, 2025"), and ask for comparisons with previous periods.